"Couldn't load widget" may appear on a Claude-made home screen widget in Claude for Android, a feature in beta on the Pro, Max, and Ultra plans. There are two responses: tap it, or ask Claude to fix it. A fix can be requested in the chat where you made the widget, or through the Tell Claude what to change box on the widget's page.